`ydoc.getMap('app-state')` returns the shared map that holds app state in the Y.js CRDT pattern for Zoom Apps Collaborate mode, as shown in the Zoom plugin's guide, where `ydoc` is the app's `Y.Doc`. Writing with `sharedMap.set(key, value)` syncs to all peers automatically. A callback passed to `sharedMap.observe()` receives an event whose `keysChanged` reports which keys changed.

```javascript
const sharedMap = ydoc.getMap('app-state');

sharedMap.set('counter', (sharedMap.get('counter') || 0) + 1);

sharedMap.observe((event) => {
  event.keysChanged.forEach((key) => {
    console.log(`${key} changed to:`, sharedMap.get(key));
  });
});
```